A graduate student in pharmacology types "Help me design a clinical study" and expects Claude to start writing immediately. She is unsure whether she wants an entire study document or just a look at comparable trials.

With the clinical-trial-protocol skill from Anthropic's `anthropics/healthcare` repository, she gets to decide first. When the skill is invoked, it tells Claude to display a welcome message with mode selection and to wait for the user's choice among three options: 1 is Research Only, 2 is Full Protocol, and 3 is Exit. The choice determines what runs next. Research Only covers Steps 0-1, collecting information on the intervention and researching similar protocols, while Full Protocol covers Steps 0-5 and ends in a complete document. A student who only wants comparable trials enters 1.